# Comparing the outputs of the Claude Code Base Action

After the Claude Code Base Action (`anthropics/claude-code-base-action@beta`) runs Claude Code in a GitHub Actions workflow, it provides four outputs. They differ in what they contain and in how they relate to command-line flags.

| Output | Content | Related flag |
| --- | --- | --- |
| `conclusion` | The execution status, either 'success' or 'failure' | None listed |
| `execution_file` | The path to a JSON file containing the Claude Code execution log | None listed |
| `structured_output` | A JSON string containing structured output fields | Applies when `--json-schema` is provided in `claude_args` |
| `session_id` | The Claude Code session ID | Can be used with `--resume` to continue the conversation |

The first two describe the run itself: whether it succeeded and where its log is stored. The last two are tied to flags, in opposite directions. `structured_output` depends on a flag given before the run, while `session_id` is a value produced by the run for later use with `--resume`.

The `claude_args` input is where `--json-schema` is supplied. It hands additional arguments straight to the Claude CLI, as in this line:

```yaml
    claude_args: '--allowedTools "Bash(git:*),Read,Glob,Grep"'
```

Despite its name, `show_full_output` is an input and not one of the four outputs. It displays the full JSON output and carries a warning that secrets may be exposed. Its default is `'false'`, yet it turns on automatically whenever GitHub Actions debug mode is active.